**"Test Network", step 4 of Zoom Windows SDK authentication troubleshooting**

"Test Network" is the fourth and last troubleshooting step in the Zoom plugin's Windows Meeting SDK authentication guide. It takes place before the app calls `SDKAuth`, the function that begins authentication with a JWT (JSON Web Token). The test consists of trying to access zoom.us or checking the internet connection. The guide's snippet prints a message and marks the check itself with a comment:

```cpp
// Before SDKAuth
std::cout << "Testing network..." << std::endl;
// Try to access zoom.us or check internet connection
```